"Logout", in the "More options" menu of the Claude for Microsoft 365 add-in, disconnects the add-in from its current connection. A member whose add-in in Excel, PowerPoint, Word, or Outlook is already connected selects it before signing in to an organization managed from the Enterprise Admin Console, then selects "Sign out" if asked. The step has a permanent cost: it deletes the member's saved Outlook conversations, their writing style, and what Claude has learned about their writing.